To keep outsiders away from an on-call handover tool, an engineer was about to maintain an email allowlist in code. Everyone who needs the tool already belongs to the company's Claude Console organization.

Sign in with Claude (in beta) has a setting for this, and it skips Anthropic's review. On the OAuth app's **Settings** tab in the Claude Console, she goes to **Who can link**, selects her organization and saves. The status changes to **Active**. For this kind of app, that label doesn't mean the public can get in: members of the organization can sign in, and nobody else can.

One consequence is worth noting before colleagues depend on it. If the company later opens the app to other people, members may be unable to sign in until Anthropic approves it.